**Agent memory and self-run workers**

Agent memory is the Claude Managed Agents feature that keeps memory across sessions. On a self-hosted server, it carries a requirement for teams that run their own workers, the processes that execute an agent's built-in tools such as `bash`. Those workers must have a `/mnt/memory` directory, and it must be writable. The arrangement matches the one used for memory stores in self-hosted sandboxes.